**Handover note: taking ownership of risk detection**

You are inheriting our risk detection setup on self-hosted Claude Managed Agents. The feature runs checks on the sessions of agents that we choose and lists the risks it finds in the console on our server. This note covers getting in, adjusting coverage, and getting notified.

**Getting in.** Our Claude Console organization already has access to self-hosted Claude Managed Agents. As a member, sign in to the Claude Console at platform.claude.com and switch to that organization. A team without such an organization would request access from its Anthropic account team. Setting up risk detection in the console on our server takes the `admin` role.

**Adjusting coverage.** We made the first selection at setup. On the **Risk detection** page we clicked **Turn on risk detection**, unchecked the two prototype agents that we wanted left out, and finished with **Turn on for all agents**. That choice isn't fixed. When a prototype is ready for review, or an agent should be dropped from it, click **More actions** (⋯) and then **Select agents**. Remember that checks send recent session content to our inference provider and that we pay for those calls.

**Getting notified.** Email alerts rely on the server having email set up first. If you rebuild the server and still want alerts, configure email on it before counting on them.

**What we left alone.** We haven't enabled **Auto-pause**, which pauses agents automatically. It is switched on separately, through **More actions** on the same page, with a confirmation. Talk to the agent owners before you change it: a pause stops an agent's running sessions, blocks new ones, and ends the sandboxes of all its sessions, and resuming doesn't bring those sandboxes back.